# Questions and Answers on ASM Metadata Documents

*Which standard do these rules belong to?*
They concern the Allotrope Simple Model (ASM), which represents laboratory instrument data in JSON with semantic consistency. The rules below come from the ASM schema overview of the instrument-data-to-allotrope skill, in the bio-research plugin of Anthropic's knowledge-work-plugins GitHub repository.

*Which metadata is mandatory?*
Every ASM output must include both a data system document and a device system document.

*How does a file record its origin?*
The data system document does so. `file name` gives the source input filename, `UNC path` gives the path to that file, and `software name` names the instrument software that generated it. `ASM file identifier` is the output filename.

*How is the conversion recorded?*
`ASM converter name` identifies the parser, as in "allotropy_beckman_coulter_biomek", and `ASM converter version` is a version string. The seventh field, `data system instance identifier`, takes a system ID or "N/A".

*How is the instrument described?*
The device system document gives the main instrument's serial in `equipment serial number` and the vendor's name in `product manufacturer`. Its `device document` array lists sub-components, such as probes and pods.

*Does a pod's serial go in `device identifier`?*
No. That field takes a logical name such as "Pod1". The component's serial belongs in the entry's own `equipment serial number`, and its vendor in the entry's `product manufacturer`. A fourth field, `device type`, takes a standardized type such as "liquid handler probe head".